Four questions shape a review of marketing content against configured brand guidelines: whether it sounds like the brand, uses the right words, carries the approved messages and follows the style guide. In Anthropic's Marketing plugin these correspond to dimensions named Voice and Tone, Terminology and Language, Messaging Pillars, and Style Guide Compliance. The `brand-review` skill applies all four, on the condition that brand guidelines have been configured.